A 6th-grade reading level is the usual target for client communications in legal aid, according to a skill in Anthropic's claude-for-legal GitHub repository. The figure is offered to law school clinic supervisors as they decide what level their own practice-area guide should specify. It appears in the checklist of `/legal-clinic:build-guide`, the guide-authoring skill of the legal-clinic plugin.